`legal.local.md` is the local settings file from which Anthropic's Legal Productivity Plugin reads an organization's negotiation playbook, risk tolerances and standard terms. Where it is saved depends on the product. In Cowork, Anthropic's agentic desktop application, it can go in any folder shared with Cowork via the folder picker, and the plugin finds it automatically. In Claude Code, it goes in the project's `.claude/` directory.